**Two kinds of credential, two headers: access tokens from the `ant` CLI**

A request to the Claude API can carry one of two different credentials, and each has its own HTTP header. An API key travels in `x-api-key`. An access token travels in `Authorization`, preceded by the word `Bearer`. The two are not interchangeable: `x-api-key` is reserved for API keys, so an access token does not belong in it.

Access tokens matter to anyone who uses `ant`, the command-line tool for Claude Platform. Signing in with `ant auth login` gives the CLI credentials, and those credentials are not confined to `ant` commands. `curl` or any other HTTP client can use them to call the API, provided that the client receives the token and sends it in this form:

```text
Authorization: Bearer <token>
```

One command hands the token over:

```bash
ant auth print-credentials --access-token
```

What it prints is the access token of the CLI's active profile, so the active profile decides which token an HTTP client ends up sending.

Access tokens expire, and the command accounts for that. When the token has already expired, or is close to expiring, the CLI refreshes it first and then prints it. A developer who runs the command again before each request therefore has no separate refresh step to write.

This arrangement has one boundary. In CI (continuous integration) pipelines, calls to the Claude API should authenticate with Workload Identity Federation instead of credentials from `ant auth login`.